Ingrid runs a support desk and uses Claude Code with a tool, written by another team, that closes tickets. She asks Claude to close one and gets this back:

```
The server's response is not a valid MCP response, so it was not read
```

The tool is provided by an MCP server, and Claude Code did not read that server's reply because the reply wasn't valid MCP. With the reply unread, Ingrid can't tell from the session whether the ticket was closed. Two steps apply. First, before retrying, she checks whether the request ran, which here means looking at the ticket's status in the ticket system. Second, she reports the error to the MCP server's author, in her case the team that wrote the tool, and includes the message text.